**Q: I asked Claude Code for a mod and it started running without any confirmation. I thought it always asked first. What happened?**

Check which permission mode the session was in. In `auto` and `bypassPermissions` modes, Claude Code can enable hot reloading without asking you, and the mods Claude wrote then load when the turn ends. A mod is a plugin whose code Claude Code calls when events happen.

To be asked first, start a new session in `default` or `acceptEdits` mode. You can also switch an existing session to either of those modes, provided you do so before asking for that session's first mod. Creating mods requires Claude Code v2.1.287 or later.